**My runner writes absolute paths into `ref` so nothing can get lost. Any reason to change that for a Claude hill-climbing eval?**

Change it. In the `/claude-api hillclimb` workflow, `ref` is the path field of an `attachments` entry, and it should be relative to the flow root wherever it appears, on `results.jsonl` rows and on trace turns alike:

```json
{"kind":"html","ref":"v2/out/case_3.html"}
```

The rule covers both report types. The full viewer uses the path to render the file in its Transcripts tab. The lite report renders no artifacts, so you and the analyzer (the step that reads transcripts to propose changes) open the referenced files directly.